**Q: I've been treating `allowed-tools` as a sandbox: list two tools in SKILL.md and Claude can touch nothing else. Correct?**

No. In a Claude Code skill, the `allowed-tools` frontmatter field pre-approves tools; it doesn't fence Claude in. Listed tools run without an approval prompt when the skill is invoked, and Claude can still call tools you left off the list, subject to your permission settings.

The field isn't an absolute guarantee in the other direction either. In auto mode, the classifier can block a Bash or PowerShell command even though it appears in `allowed-tools`.

To actually block tools while a skill is active, list them in the skill's `disallowed-tools` field.